Client-side direct execution and self-managed sandboxed execution look identical to Claude. Both are developer-built versions of programmatic tool calling, the pattern that the Claude API also offers in managed form. In each, the developer supplies a code execution tool and describes which functions are available in that environment, and Claude calls the tool with code. The difference is location. The first runs the code locally in the application with no sandbox, while the second runs it in a sandboxed container with security restrictions such as no network egress.